**I'm new to equity research and trying Anthropic's initiating-coverage skill. How much detail is it supposed to give about the people running the company?**

It asks for a fair amount. The Management Team section of the Task 1 (Company Research) template in the initiating-coverage skill profiles 3-4 key executives. Each profile is headed by the person's name and title and runs 300-400 words. A governance section follows the biographies. The template lays it out this way:

```
3. MANAGEMENT TEAM (1,000-1,400 words)

[Name], [Title]
[300-400 word bio]

[Repeat for 3-4 key executives]

[Governance section]
```

The skill's quality standards add that each bio must include the executive's current role, prior experience, key accomplishments and education.